**Picture first, question second**

Where does the prompt go when an image is sent to Claude? It is not a field of the image block, and it does not need a second message. Anthropic's Python vision examples for the Claude API put the image at the start of the user message's `content` list and the wording right behind it, for inline base64 images and linked images alike. The wording has its own content block, a text block with `"type": "text"`.

```python
import anthropic

client = anthropic.Anthropic()

image_block = {"type": "image", "source": {"type": "url", "url": "https://example.com/image.png"}}
question_block = {"type": "text", "text": "What's in this image?"}

response = client.messages.create(
    model="claude-opus-5-6",
    max_tokens=16000,
    messages=[{"role": "user", "content": [image_block, question_block]}]
)
```